Hannah keeps a note file of corrections that she pastes in whenever she drafts an outage review with Claude: the tone rules and the wording for service-level agreement (SLA) credits. As support director at a small software firm, she would like to stop pasting.

Claude Cowork lets her save the work as a skill of her own, so the task runs with her standards from then on. She first tells Claude her rules for the incident review, such as the tone guide and the SLA-credit language, which takes a few minutes of conversation. Then she sends:

```
Make what we've done in this task so far into a skill called /incident-review.
```

Hannah reviews the skill that results and saves it if Claude hasn't already done so.